**Design note: finding the workspace of a Claude Compliance API activity**

Our report groups records from the Claude Compliance API feed (`GET /v1/compliance/activities`) by workspace. The workspace ID sits in a different place depending on the activity type, so the lookup branches on `type`.

*Agent records.* `platform_agent_updated` (an agent, named by `agent_id`, was updated on the API platform) and `platform_agent_session_updated` (an agent session, named by `session_id`, was updated) have an optional `workspace_id` at the top level.

*Clearance records.* `platform_clearance_workspace_grant_request_cleared` reports that a workspace's clearance grant request was removed. Its top-level `workspace_id` is the tagged ID of that workspace.

*New API keys.* `platform_api_key_created` places the information in `scope`, with three cases. A key in one workspace yields `{"type": "workspace", "workspace_id": "wrkspc_..."}`, and the default workspace is spelled out by ID like any other. An identity-linked key with no workspace yields `{"type": "organization"}`. A record older than the `scope` field may omit it, which means unknown rather than organization-wide.

*App Attest records.* `platform_app_attest_authentication` nests the value in the optional `event_data` object, where `workspace_id` is the workspace that the minted token is bound to. Its neighbors are `external_client_id`, the registered external client that the device presented, and `kid_hash`, a truncated hash of the device's attested key identifier.

```python
def workspace_of(activity):
    kind = activity.get("type")
    if kind == "platform_api_key_created":
        scope = activity.get("scope") or {}
        if scope.get("type") == "organization":
            return "organization-wide"
        return scope.get("workspace_id")
    if kind == "platform_app_attest_authentication":
        return (activity.get("event_data") or {}).get("workspace_id")
    return activity.get("workspace_id")
```

This Python function returns `None` when a record names no workspace.